Shippo's plugin for Claude is operated through plain-language requests. Its Claude marketplace listing says "Just ask in plain language" and gives four examples: rate-shop a parcel, buy the right label, check a delivery status, or confirm an address before shipping. To rate-shop a parcel means to compare carriers' rates for sending it.